**Following several threads in a multiagent session**

Multiagent sessions in Claude Managed Agents involve several threads, and a Developer or Admin (the only roles with access) can follow them separately in the Console session viewer. To learn which thread costs the most or holds the largest context, compare status, context size and cost per thread, switch to a thread, and read the context-size chart for it. Those functions are in the Inspector side panel's **Threads** tab, while the lane-per-thread picture is the timeline minimap.